Several bureaus feed one OpenTelemetry collector, and the engineer who maintains the dashboards cannot tell which records come from which environment. Claude for Government has **Telemetry resource attributes** for this, on the admin portal's **Config** page. The setting adds labels, such as an agency or environment name, to every telemetry record each product sends, so the collector can tell where each record comes from. It applies to all products and is not set by default.

The lists do not combine across levels. Suppose the tenant sets an agency name label and one organization then sets only an environment label. A list set at an organization or group replaces the inherited list, so that organization's records lose the agency name. The organization's list needs to repeat the agency name and any other attribute that should still apply.